**Q: How is a takedown letter from the ip-legal plugin laid out, and who do I address it to?**

The takedown skill in anthropics/claude-for-legal's ip-legal plugin builds a DMCA notice in five parts. It opens with the sender's address block and the date. Next comes the recipient, then the subject line "Re: Notice of Copyright Infringement pursuant to 17 U.S.C. §512(c)". The six statutory elements of §512(c)(3)(A) follow, numbered or clearly set apart, and a signature line closes the notice. The recipient is the service provider's designated DMCA agent, which you look up in the Copyright Office's DMCA Designated Agent Directory at `https://www.copyright.gov/dmca-directory/`.